**Worked example: polling an MCP task against its TTL**

A Model Context Protocol (MCP) client called a tool and received a task handle under the Tasks Extension. The rules used here come from SEP-2663, created on 2026-04-27 and now Final. The proposal is a historical record, and authoritative requirements are in the current MCP specification.

The client polls with `tasks/get`, whose `params` contain a single string field, `taskId`:

```json
{
  "jsonrpc": "2.0",
  "id": 2,
  "method": "tasks/get",
  "params": { "taskId": "786512e2-9e0d-44bd-8f29-789f320fe840" }
}
```

The server replies:

```json
{
  "jsonrpc": "2.0",
  "id": 2,
  "result": {
    "resultType": "complete",
    "taskId": "786512e2-9e0d-44bd-8f29-789f320fe840",
    "status": "working",
    "createdAt": "2025-11-25T10:30:00Z",
    "lastUpdatedAt": "2025-11-25T10:30:20Z",
    "ttlMs": 60000,
    "pollIntervalMs": 5000
  }
}
```

The task is still running even though `resultType` reads `"complete"`. That value is required because `GetTaskResult` (`Result & DetailedTask`) is the standard result shape for `tasks/get`. The same value is required on `UpdateTaskResult`, the reply to `tasks/update`. Progress is read from `status`.

The time to live is measured from creation, not from the last update. Adding 60000 ms to `createdAt` gives 10:31:00Z. Suppose the task later asks for input and the client answers with `tasks/update`. If 10:31:00Z passes and the observable status has not reflected that update, the client MAY consider the task unusable. This backstop applies only when `ttlMs` is non-null.

The deadline can move, because `ttlMs` MAY change over the task's lifetime. A later response reporting `"ttlMs": 120000` would shift it to 10:32:00Z.

The server has matching freedom. At any point after the TTL elapses it MAY mark the task `failed`, and it MAY then delete the task whenever it chooses.